Quieter logs are all that the developer of a garden center's plant-care agent is after. The server runs under Docker Compose from an extracted archive, and the developer isn't sure which file to change or how to confirm the change worked.

For self-hosted Claude Managed Agents on Docker Compose, the settings file is `compose.config.yaml`, found next to `docker-compose.yml` in the extracted archive. Setting the log level there looks like this:

```yaml
logging:
  level: warn
```

Then, from the directory holding that file, restart the server and look at its state:

```bash
docker compose restart cma-server
docker compose ps cma-server
```

The second command is the real test. A restart reports success even when the server is unable to start, so a clean exit from the first command proves little. The edit is done only when `docker compose ps cma-server` shows `healthy`.